**Q: I'd like starting values rather than guesses. How many silent tool calls before I prompt my Claude agent for a status update, how often, and with what wording?**

Anthropic's Python example for the Claude API waits for five silent steps and sends no more than three reminders while the agent stays quiet:

```python
REMINDER = (
    "The user hasn't heard from you in a while: "
    "say in a few words what you're doing, then continue."
)
QUIET_LIMIT = 5
MAX_REMINDERS = 3
```

A silent step is one whose response shows the user no text and no progress update. The reminder goes out as a turn-scoped system message, meaning a `system` message with `"clear_at": "next_user_message"`. The example runs on `claude-opus-5-6` with the betas `thinking-display-updates-2026-08-18` and `mid-conversation-system-clear-at-2026-08-21`.